**Handling review tasks and asset comments in Claude**

Commenting on a brand asset from Claude corresponds to the listed tool `frontify_create_asset_comment`, and fetching existing comments corresponds to `frontify_get_asset_comments`. Workflow tasks have their own tools, `frontify_create_workflow_task` and `frontify_delete_workflow_task`, while `frontify_add_workflow_checklist_item` is named for adding a checklist item. These five workflow and comment tools are part of the tool list that the Claude marketplace on claude.com shows for the Frontify plugin.